**Q: If I fill in several matchers on a Workload Identity Federation rule, is it "any of these" or "all of these"?**

All of them. The `match` block on a Claude Platform federation rule decides whether Anthropic accepts an incoming JWT, and the token has to satisfy every matcher that you populate. Four matchers exist: `subject_prefix`, `audience`, `claims`, and `condition`. This block accepts a token only if both checks pass:

```json
"match": {
  "subject_prefix": "repo:acme-corp/*",
  "claims": { "ref": "refs/heads/main" }
}
```

There is also a minimum. You must set at least one of `subject_prefix`, `claims`, or `condition`. Anthropic rejects an empty block and a block holding only `audience`, as a guard against rules that would accept every token from an issuer.